**How do I keep `find_one_by` on `anthropic_beta_memory` from going into nested folders? I only want the top level under my prefix.**

Set `depth` to `1`. In the `find_one_by` block of this Anthropic Terraform provider data source, `depth` is a Number that sets how far below `path_prefix` to list, where `path_prefix` is the start of the memory paths you want, such as `/notes/`.

The default is `0`, which lists every memory below the prefix. Passing `1` lists only the direct children, and deeper memories are then grouped into `memory_prefix` items.

```hcl
data "anthropic_beta_memory" "example" {
  memory_store_id = "memstore_..."
  find_one_by = {
    path_prefix = "/notes/"
    depth       = 1
  }
}
```